**Where to find guidance on testing a Zoom integration before release**

A developer preparing a Zoom integration needs credentials apart from production, accounts to test with, a way to try webhooks on a local machine, and sandbox modes for the SDKs. Claude's Zoom plugin gathers these topics in one place. The work draws on two plugin skills, webhooks (webhook testing) and general (app configuration). The document is titled "Testing & Development Environment" and sits at `partner-built/zoom-plugin/skills/general/use-cases/testing-development.md` in the `anthropics/knowledge-work-plugins` repository on GitHub.